Working on a platform client for the Anthropic SDK for TypeScript, Hiroshi finds that the cloud platform doesn't offer one part of the API that the main client exposes. He needs to decide what a developer should see on reaching for that missing part.

The CLAUDE.md file of `anthropic-sdk-typescript` allows two outcomes under the rules the Claude SDKs share. A resource that a platform doesn't serve is either left off the client's type, or it fails with an error that says so.

With the first option, the resource is absent from the platform client's type. With the second, the resource can be called, and the resulting error states that the platform doesn't serve it. Hiroshi chooses one of the two for his change in the relevant package under `packages/{aws,bedrock,foundry,google-cloud,vertex}-sdk`.